**Host-side cache of MCP tool definitions**

"Cache tool definitions" is a guideline for Model Context Protocol (MCP) hosts that implement progressive discovery, where definitions enter the model's context only as needed. Once the host has fetched a definition from a server, it should memoize that definition host-side. Re-injecting the definition later then needs no further `tools/list` round trip. This cache is separate from whatever is currently in the model's context.